Building one agent for shoppers and another for internal staff does not have to mean two separate designs. In Anthropic's approach, a common architecture, a common set of tools, and a common setup serve both, with a presentation layer included. What varies is the selection of skills, which each team chooses according to need and which are tuned to the team's industry. This shared design belongs to the Claude commerce agent blueprint.